# Where Claude Code settings take effect after version 2.1.359

Claude Code reads configuration from several places, among them user settings, managed settings, the `--settings` option, and files such as `.claude/settings.local.json` inside a repository. Version 2.1.359, released on January 5, 2027, changed what some of these places are able to do.

**User settings and auto mode.** Auto mode has built-in rules, and a person can write their own `soft_deny` and `hard_deny` lists. From 2.1.359, lists written in user settings were added to the built-in rules. Replacing the built-in rules called for `--settings` or managed settings.

**User settings and the sandbox.** When the sandbox blocked a site and the person chose "always allow", the release saved that choice in user settings. An allowance given while working in one project therefore held in all of that person's projects.

**A subfolder's local file.** A `.claude/settings.local.json` that belongs to a subfolder lost two powers. It granted no outside folders while either `blockReadsOutsideWorkingDirectories` or `blockWritesOutsideWorkingDirectories` was on, and `/add-dir` became the way to add such a folder. Its `autoMemoryDirectory` value was also ignored, so that setting has to go in the file at the repository root.

**A file that breaks mid-session.** If a settings file got a mistake while a session was running, Claude Code 2.1.359 kept the file's last good version in force until someone fixed it. The preserved version was partial: its hooks kept working, while its allow rules did not carry over.